A newsroom's headline-suggestion service runs on Cloud Run, and the developer is deciding how Anthropic should recognize it. Her draft identifies the service only by its readable account address, and she has ignored the long number that also appears in the Google token.

She is writing a federation rule for Workload Identity Federation (WIF), which exchanges Google identity tokens for short-lived Claude API access tokens. The rule should match on two claims. `email` is the human-readable service account address, and `sub` is the account's opaque numeric unique ID. Google never reuses that ID, so pinning it protects the rule if someone deletes the account and creates another with the same email.

```json
"match": {
  "audience": "https://api.anthropic.com",
  "claims": {
    "sub": "104892101234567890123",
    "email": "inference-worker@my-project.iam.gserviceaccount.com"
  }
}
```

She can look up the ID with:

```bash
gcloud iam service-accounts describe inference-worker@my-project.iam.gserviceaccount.com --format='value(uniqueId)'
```